**All my manager told me is "Claude on Google Cloud, in TypeScript." What do I need to ask before I install anything?**

Ask who manages the offering, because Claude Models on Google Cloud comes in a Google managed form and an Anthropic managed form, and each has its own client.

For Google managed, use `AnthropicVertex`:

```bash
npm install @anthropic-ai/vertex-sdk
```

For Anthropic managed, use `AnthropicGoogleCloud`, which is in beta:

```bash
npm install @anthropic-ai/google-cloud-sdk
```

If the answer is Anthropic managed, ask for the workspace ID as well. You supply it to `AnthropicGoogleCloud` by passing `workspaceId` to the constructor or by setting the `ANTHROPIC_GOOGLE_CLOUD_WORKSPACE_ID` environment variable.